When an LLM gateway receives Claude Desktop's request for a user's limits, `GET /api/oauth/usage`, the request carries the credential of the user whose limits are wanted. That credential arrives as `Authorization: Bearer`. Whether the administrator's configured headers come along depends on the app version: they are included from Claude Desktop 19.56994.0 onward. No usage request is made at all for a static API key or for the `x-api-key` auth scheme.